**Getting an SDK and a first response from a `:rawPredict` endpoint**

Requests that end in `:rawPredict` or `:streamRawPredict` and carry the model name in the URL reach Claude through Agent Platform, where Google is the operator and Google Cloud manages the rate limits. Someone new to this route has to put an SDK in place and then send an opening request. Those two jobs are the subject of the guide for Claude Models on Google Cloud (Google managed), which a developer can read at https://platform.claude.com/docs/en/build-with-claude/claude-models-on-google-cloud/google-managed.